After lunch, a backend developer reopens his terminal, and the agent he created an hour earlier is now reported as not found. He has changed no files.

The CLAUDE.md of the Eval-Driven Agent Development workshop (GitHub repository anthropics/cwc-workshops), which instructs Claude, anticipates this. It says that a resource suddenly returning a 404 probably means Claude is running in a different terminal. The fix it gives is to load `ANTHROPIC_API_KEY` from the `.env` file.

That file exists because of an earlier instruction. During setup, Claude is told to write `ANTHROPIC_API_KEY` from its environment into `.env` for reference, in case the terminal is reopened and loses the value. One condition applies: if `.env` already holds a key, Claude must not overwrite it. Once the key is loaded again, the developer can retry the request that failed.